A development associate at a land trust is tired of explaining, at the start of every task, which system holds the donor list and which folder holds the grant files.

The Claude for Nonprofits plugin from Anthropic has a skill that removes that repetition by mapping the organization. The associate asks Claude to map the organization, and Claude asks where each kind of record is kept, such as donor data, grant files, finances and policies. With memory turned on, Claude saves that map for each person. It then offers to connect the tools that it can't reach yet. Every other skill in the plugin reads the map first, so Claude knows where to look and the associate doesn't have to point it to the same place for each task. Saving the map depends on memory being on.